Late in the month, an events planner asks Claude in a Slack channel to work through a vendor comparison. Partway along, Claude replies in the thread that it couldn't finish because the spend limit is reached.

The spend limit is the monthly cap that her organization set on how much of its usage balance Claude Tag can use. When usage reaches it, Claude stops and tells the requester in the thread. Her next step is to ask an admin to raise the limit, which is done on the usage page at `claude.ai/admin-settings/usage/claude-tag` and can be done at any time. The limit also resets at the start of each month. This message differs from a rate limit notice, which names a short wait, usually a few seconds.